# Lab exercise: reconcile a session's threads and tokens

**Setup.** Run a Claude Managed Agents session (beta header `managed-agents-2026-04-01`) whose agent delegates to subagents and has this setting in its `multiagent_20261001` block:

```json
{ "advisor": { "type": "enabled", "model": "claude-opus-5-6" } }
```

The advisor is a model that the primary thread consults for guidance while it works. Each consultation runs on its own thread. Use a platform other than Amazon Bedrock, which doesn't offer advisor models.

**Task 1: pick out the consultations.** Fetch the session's thread list and keep the threads whose `agent` has the advisor form:

```json
{ "type": "advisor", "model": "claude-opus-5-6" }
```

The `model` is the one you configured. Confirm that `parent_thread_id` on each of these threads points to the primary thread.

**Task 2: compare with the agent's view.** Ask the agent to call its `list_agents` tool. The advisor won't be in the result, because it isn't a subagent. For the same reason `send_to_agent`, which sends a subagent a follow-up message, can't reach it.

**Task 3: count child threads.** A session has a 25-child-thread limit. Subtract the advisor threads before you compare your count against it. They are exempt, so consultations leave all the slots to other child threads.

**Task 4: account for the tokens.** Read the usage on each advisor thread, then read the session's usage totals. The consultation tokens show up in both places, so adding advisor-thread usage on top of the session totals counts them twice. Price those tokens at the advisor model's rates, here those of `claude-opus-5-6`, not the rates of the agent's own model. If the session has a budget, the consultations draw it down at the advisor model's list price.